**Q: Do I have to implement every MCP feature before my client or server is usable? And what happens as the protocol grows?**

You don't need everything up front. The Model Context Protocol (MCP) is built so that features can be added to servers and clients progressively. The core protocol covers only the minimal required functionality, and anything beyond that can be negotiated as needed, including through extensions to the protocol.

Growth is part of the design as well. Servers and clients evolve independently of each other, the protocol is designed for future extensibility, and backwards compatibility is maintained. You can start with the core plus the capabilities you need today and take on more later.